A live transcription error in the Zoom Video SDK for Windows is reported with a pair of languages, `spokenLanguage` and `transcriptLanguage`, by `onLiveTranscriptionMsgError`. Transcription messages come as an `ILiveTranscriptionMessageInfo* messageInfo`, the argument shared by `onOriginalLanguageMsgReceived` and `onLiveTranscriptionMsgInfoReceived`. The feature's status is passed to `onLiveTranscriptionStatus`. These four methods sit in `IZoomVideoSDKDelegate`, the SDK's C++ callback interface, according to the partner-built Zoom plugin in Anthropic's knowledge-work-plugins repository.

```cpp
virtual void onLiveTranscriptionMsgError(ILiveTranscriptionLanguage* spokenLanguage,
                                        ILiveTranscriptionLanguage* transcriptLanguage) = 0;
virtual void onOriginalLanguageMsgReceived(ILiveTranscriptionMessageInfo* messageInfo) = 0;
virtual void onLiveTranscriptionMsgInfoReceived(ILiveTranscriptionMessageInfo* messageInfo) = 0;
virtual void onLiveTranscriptionStatus(ZoomVideoSDKLiveTranscriptionStatus status) = 0;
```